# Exercise: Has This Hillclimb Reached a Plateau?

**Setup.** A team is raising the accuracy of a Claude-powered support agent with `/claude-api hillclimb`. They chose "until plateau," the recommended stopping option. It ends the loop once the target metric improves by less than a threshold *delta* for K consecutive rounds, or once a guardrail metric (any other recorded metric, which must not get worse) regresses outside noise. Their measured noise floor is 1.5 points. They set delta to 2 points and K to 3. All figures are illustrative.

| Round | Gain in accuracy | Guardrails |
|---|---|---|
| 1 | +6.0 | within noise |
| 2 | +1.0 | within noise |
| 3 | +0.5 | within noise |
| 4 | +3.5 | within noise |

**1. Should the loop have stopped after round 3?** No. Only rounds 2 and 3 fell below delta. Two flat rounds are too few to call a plateau, which is why K must be 3 or more.

**2. Would delta = 0.5 have been more rigorous?** No. Delta belongs above the noise floor. The eval cannot resolve differences of 0.5 when its noise is 1.5, and a threshold that fine never fires honestly.

**3. Round 5 gains 4 points, but latency, a guardrail, worsens beyond noise. What now?** The loop stops and reports. A guardrail regression ends it regardless of the gain.

**4. The lead wants to steer every edit. Which option fits?** "One round at a time": propose, run, report, ask again. The third option is a fixed N rounds, followed by a report and a question about continuing.

**5. Is check-in frequency configured separately?** No. The selected option fixes both the stopping condition and the check-in cadence, and the loop runs on its own in between.